"Building AI agents for financial services," Anthropic's article of October 30, 2025, says the observability and human-in-the-loop mechanisms built for simpler use cases become even more critical as complexity increases. It calls for four things. Comprehensive audit trails should track every agent decision and data source used. Real-time monitoring should detect edge cases or uncertain scenarios that require human judgment. Escalation protocols should automatically route complex cases to appropriate specialists based on clear criteria. Performance metrics should measure business outcomes and workflow integration success as well as technical accuracy.